A Claude Enterprise MCP tunnel can sit behind a TLS-intercepting forward proxy with no custom images at all. That happens when two conditions hold together: you use your own certificates with no setup token, and the tunnel client's connections are left out of inspection. If you keep that exemption but use a setup token, the forward proxy's CA certificate goes into `tunnel-gateway` alone, and `tunnel-client` stays as published. Both outcomes belong to the choice called "Exempt the tunnel client".